**Q: Our gateway's logs show the same `jti` on lots of Claude Tag requests. Looks like a replay attack, so should we block repeats?**

Don't block them. The `jti` claim is the unique ID of a Claude Tag identity token, and in Federated agent access Claude reuses a token for a session's requests to the same gateway. Reuse lasts about five minutes, half the token's lifetime, or until the gateway answers 401 to it; this is current behavior and may change. A busy session can also use many tokens at the same time. Your gateway will therefore see new `jti` values often and the same `jti` on many requests, and a repeat isn't a replay. Google Cloud and an authorization server each see a token once per exchange.